A scientist learning to work with AI can start by planning the collaboration and deciding which data is comfortable to share, then supply the AI with context and goals. After that come seven habits usable with any AI tool, practice in handing over whole workflows, a look at how far Claude's evolving capabilities reach, and finally personal benchmarks. This path, from groundwork to benchmarks, is the outline of AI Fluency for Scientists (beta) on Claude Academy.